**Putting a commerce-agents SDK runtime on Google Cloud**

Three environment variables are needed before the shopping or merchant agent from Anthropic's commerce-agents repository can run on GCP Vertex AI through the Claude Agent SDK. Google's Application Default Credentials handle sign-in, a dated model id takes an `@` ahead of its date while otherwise keeping its first-party form, and `ANTHROPIC_VERTEX_BASE_URL` can be added if wanted. The project goes in `ANTHROPIC_VERTEX_PROJECT_ID`, the region in `CLOUD_ML_REGION`, and the platform switch is `CLAUDE_CODE_USE_VERTEX=1`.

```python
from merchant_agent_sdk import make_options

options, toolset = make_options()
options.env.update({
    "ANTHROPIC_VERTEX_PROJECT_ID": "your-project",
    "CLOUD_ML_REGION": "your-region",
    "CLAUDE_CODE_USE_VERTEX": "1",
})
```